A bug flagged by a test or a comment, a performance regression that needs analysis and proposed optimizations, and a feature that must be implemented in a branch and then opened as a merge request (MR) can all be handed to an AI job in a GitLab pipeline. So can creating or updating an MR from an issue description or comment, and iterating on requested changes after follow-up comments. The tool for these tasks is Claude Code for GitLab CI/CD, which is in beta.